**Decision guide: which wording goes on an ERP scope line**

The Claude for Manufacturing plugin keeps a plant profile with an `### ERP scope` section, which the `onboarding` skill fills in. The samples in its reference file `erp-scope.md` use distinct wordings for distinct situations.

**Has the question not been answered yet?** Write **not set** and add the line to the gaps list. Leaving the line out is never allowed, because a missing line reads as "nothing to configure."

**Does a record type exist in the account with nothing for this plant in it?** On the Record types line, where every type gets a status, use "present, none for this plant" in place of "present" or "absent". The NetSuite sample marks `itemfulfillment` this way and marks `workorder` absent.

**Is Standard Costing switched off in NetSuite?** The Cost fields line, which names the field for each cost meaning, notes standard cost as "not used (Standard Costing off)".

**Does the purchase price field `cost` equal the sell price on all the plant's parts?** Flag it "not a cost basis".

**Is the ERP Infor M3?** Record standard cost as not available from M3 and put it on the gaps list. Last purchase price then comes from purchase order lines.

**How is each M3 call labelled?** The sample Calls line shows MMS200MI, MMS060MI, PMS100MI, OIS100MI head, MWS411MI, PPS200MI and CRS620MI as calls that answer. It gives "not used" to MMS200MI_GetItmPrice and OIS100MI_SearchQuotation.

**Did a check fail with an error?** Report the error and mark the record type or call **not checked**. A NetSuite record type whose query failed with a SuiteScript error is never marked absent.